**The AI drafted my diligence statement and I've adjusted it for my readers. Good to paste in?**

One step remains, and it is easy to skip: verify the statement itself. An AI diligence statement, the note explaining what AI did, what you did and how you checked the result, is a claim about your process, so it has to be accurate. Read it carefully against what really happened. If it says you "verified all citations," make sure that you did. If it says you "cross-referenced with primary sources," confirm that this describes your actual work. This verification is the fourth and final step when creating a diligence statement with an AI tool.